**Why Cox Communications needed a new growth playbook**

Cox Communications, described in a June 29, 2026 Claude case study as the largest private broadband provider in the United States, serves six million customers with a workforce of 15,000. Its fiber network reaches roughly 12 million homes and businesses. When the company adopted AI, working with Claude and its strategic transformation partner Accenture to rebuild how it markets and sells, leadership named three priorities: revenue growth, customer experience and cost. Growth ranked first and was the hardest of the three to deliver.

The difficulty showed in marketing to business customers. For years Cox had sent the same broad campaigns to everyone. Sarah Kim, Head of Marketing for Cox Business, said, "The one-to-many marketing approach was no longer delivering the growth we needed." Meeting revenue ambitions, she said, required a more targeted, personalized approach, and AI became essential to operationalize and scale that go-to-market model across marketing and sales.

Field sales had its own limits, because the work was fairly manual. A seller would open Salesforce, research every prospect by hand and put together a prep sheet, which was sometimes printed and carried to meetings. The data underneath was the real problem. Lead lists were expensive to build and only about 13% accurate, so sellers and marketers chased prospects that went nowhere.

Leadership had wanted a fix for a long time. Eric Pace, who leads Cox's AI Center of Excellence, had fielded one request for five years. "We want actual marketing automation," he said, "not automated steps in the flow, not more SaaS applications that make it easier for humans to do what they're already doing." The case study says that the building blocks for such automation did not exist until recently.